# A shell script that keeps a chat export current, explained

This Bash script (using `curl` and `jq`) follows the recommended Compliance API export pattern for Claude Enterprise organizations: list chats organization-wide by omitting `user_ids[]`, sort by `updated_at`, and resume from a saved cursor.

```bash
cursor=$(cat cursor.txt 2>/dev/null)
while :; do
  args=(--data-urlencode "order_by=updated_at" --data-urlencode "limit=100")
  [ -n "$cursor" ] && args+=(--data-urlencode "after_id=$cursor")
  page=$(curl --fail-with-body -sS -G \
    "https://api.anthropic.com/v1/compliance/apps/chats" \
    -H "x-api-key: $ANTHROPIC_COMPLIANCE_ACCESS_KEY" \
    -H "anthropic-version: 2026-10-21" \
    "${args[@]}") || exit 1
  echo "$page" | jq -c '.data[]' >> changed.jsonl
  next=$(echo "$page" | jq -r '.last_id // empty')
  [ -n "$next" ] && cursor=$next
  [ "$(echo "$page" | jq -r '.has_more')" = "true" ] || break
done
echo "$cursor" > cursor.txt
```

The loop moves toward newer chats because results ascend by the `order_by` field, with `id` settling ties. It never parses the cursor, since `first_id` and `last_id` are opaque. `order_by` is set explicitly because the default is `created_at`. Any time bound added here must be an `updated_at.*` bound, to match the sort key.

The last line stores the final page's `last_id`, which becomes `after_id` on the next run. No list of users is fetched at any point.

`changed.jsonl` will contain repeats. Besides brand-new chats, a run returns older chats that received a message, moved into or out of a project, or were deleted in claude.ai. A rename or other edit carries no such guarantee. Whatever consumes the file should therefore be idempotent, meaning that processing the same chat `id` twice leaves one record. An entry whose `deleted_at` is populated should be recorded as deleted rather than updated, because no content is left to fetch.